**Q: I came across a task-management skill in Anthropic's knowledge-work-plugins repo. What is it, and where do the tasks actually live?**

It is part of the productivity plugin in the GitHub repository anthropics/knowledge-work-plugins, at `productivity/skills/task-management/SKILL.md`. The skill provides simple task management, and the tasks live in one Markdown file named `TASKS.md`. That file is shared: both Claude and the user can edit it. You might ask Claude to add or complete an item in conversation, then open `TASKS.md` yourself and change a line by hand, and both edits land in the same list. The productivity plugin is designed primarily for Cowork, Anthropic's agentic desktop application, and it also works in Claude Code.